**Seeing which roles a Claude Enterprise organization has**

An administrator or integration that needs an inventory of an organization's role-based access control roles can retrieve it through the Claude API. Eligibility is limited: only Claude Enterprise organizations can use the RBAC Roles API. For those organizations, the call to make is a GET request to `/v1/organizations/rbac_roles`. That operation is named List RBAC Roles, and it sits among the beta organization endpoints.